# Worked example: does this role have `chat`?

An administrator wants to know whether an RBAC role holds the product-feature entitlement `chat`. They use the `anthropic_rbac_role_permissions` data source from the Anthropic Terraform provider, a public beta installed from the source address `anthropics/anthropic`. The data source lists the permissions of one role, chosen by the required string argument `rbac_role_id`.

```hcl
variable "role_id" {
  type = string
}

data "anthropic_rbac_role_permissions" "audit" {
  rbac_role_id = var.role_id
}

output "actions" {
  value = [for item in data.anthropic_rbac_role_permissions.audit.items : item.action]
}
```

The optional `max_items` argument, which caps the number of items fetched, is deliberately omitted. When it is unset, all items are fetched, and a value of 0 has the same effect. The administrator needs the whole list so that no relevant row is missed.

Suppose the output contains `capability_access_all` on the organization and no row reading `chat`. A check that searched only for the literal string `chat` would report that the role lacks it, and that answer would be wrong. `capability_access_all` is a blanket capability-access mode. The provider's documentation says it grants every product-feature entitlement except `inference_hooks_inspection`, so `chat` is covered.

The documentation warns about this mistake: a consumer enumerating per-feature grants should treat a blanket row, whether `capability_access_all` or `capability_access_all_ga`, as granting every product-feature entitlement it covers, or it will under-report the role's effective access.

Two further conclusions keep the administrator from over-reporting. The role has `inference_hooks_inspection` only if that entitlement appears in its own row. The blanket row also grants no model-access entitlements.